**Q: I learn best by running things. Are there working MCP App demos for charts, 3D or business tools that I can try?**

The modelcontextprotocol/ext-apps repository on GitHub has ready-to-run examples of MCP Apps, the interactive HTML interfaces that Model Context Protocol servers render in a chat. They live in its `examples` directory. For 3D and visualization, `map-server` shows a CesiumJS globe, `threejs-server` renders Three.js scenes and `shadertoy-server` covers shader effects. For data exploration, try `cohort-heatmap-server`, `customer-segmentation-server` or `wiki-explorer-server`. The business applications are `scenario-modeler-server` and `budget-allocator-server`.